# Runbook: pointing an `aks` sandbox chart at `runc` (self-hosted Claude Managed Agents)

**Scope.** This runbook covers an existing self-hosted Claude Managed Agents install whose sandbox values file, `cma-values.yaml`, has `platform` set to `aks`. The sandbox nodes are already reserved, and a RuntimeClass named `runc` already exists. `runc` is the standard container runtime, meant for nodes that can run neither gVisor nor Kata, and under it agents' commands share the node's kernel.

**1. Confirm the platform.** Running under `runc` requires `platform` to be `eks`, `aks`, or `generic`. A team with no install yet follows the stack installation until `cma-values.yaml` is saved and halts before the last `helm install`.

**2. Edit `cma-values.yaml`.** Add this block:

```yaml
runtimeClass:
  name: runc
  create: false
```

On Amazon EKS, `create: false` prevents the chart from making its own class.

**3. Roll out.** From the top directory of the archive for your server's release, run:

```bash
helm upgrade cma kubernetes/chart --namespace cma -f cma-values.yaml --wait
```

A first install uses `install` in place of `upgrade`. Anyone adapting this runbook to an existing Amazon EKS install should first finish with the sessions that use the `gvisor` class, because this command removes that class there.

**4. Verify.** Run a session so that a sandbox starts, then run:

```bash
kubectl get runtimeclass runc
kubectl -n cma get pods -l anthropic.com/role=sandbox \
  -o custom-columns=NAME:.metadata.name,RUNTIME:.spec.runtimeClassName,NODE:.spec.nodeName
```

**Pass criteria.** The RuntimeClass lists `runc` as its handler. The session's pod has `runc` in the `RUNTIME` column and one of the reserved sandbox nodes in the `NODE` column.